# Decision guide: controlling which code Claude Code plugin users receive

Maintainers of a Claude Code plugin marketplace (a `marketplace.json` catalog of plugin entries) have several controls. Choose by goal.

| Goal | Control |
| :- | :- |
| Hold one plugin at a branch, tag, or commit | Set `ref` (branch or tag) and `sha` (commit) on the plugin entry. They apply to `github`, `url`, and `git-subdir` sources. |
| Hold users at a branch or tag of the catalog | Have them append `#<ref>` to the add command, as in `your-org/your-marketplace#stable`. |
| Serve plugins that depend on yours | Create `<plugin>--v<version>` tags. A dependency's version range resolves against them. |
| Let users follow every commit | Leave `version` out of both `plugin.json` and the marketplace entry. This applies to installs other than an in-place load or one from a `command` source. |
| Offer two release lines at once | Host two marketplaces that point at different refs of the same plugin. |

## If you need two lines

The stable catalog names its ref in the entry's source:

```json
{
  "name": "stable-tools",
  "owner": { "name": "Your Org" },
  "plugins": [
    { "name": "code-formatter", "source": { "source": "github", "repo": "your-org/code-formatter", "ref": "stable" } }
  ]
}
```

Its early-access counterpart is called `latest-tools` and repeats the entry with `"ref": "latest"`. Reusing one catalog name won't work, since `name` is how Claude Code identifies a marketplace and a user can't register two identical names at the same time.

## Who selects the line

Users can add whichever marketplace suits them. Where an organization prefers to assign lines, an admin distributes the matching `extraKnownMarketplaces` entry to each group of users.